Nadia's Claude Code sandbox on Linux may reach several domains, among them GitHub's API and a package registry. She has masked her GitHub token file, yet she wants the real token sent to GitHub alone.

The `injectHosts` field of a `mask` entry in `sandbox.credentials.files` narrows the hosts for which the sandbox proxy swaps the placeholder for the real value. It is an array of strings, and `sandbox.network.allowedDomains` must also allow each host.

```json
{
  "sandbox": {
    "credentials": {
      "files": [
        { "path": "~/.config/gh/hosts.yml", "mode": "mask", "injectHosts": ["api.github.com"] }
      ]
    },
    "network": {
      "tlsTerminate": {},
      "allowedDomains": ["api.github.com"]
    }
  }
}
```

She should set the field on every entry, since without it the real value can go to any allowed host. Matching ignores ports, so it cannot separate two services on one host.